A freelance developer working on a book club's video room notices that someone who opens the page mid-session sees "not recording" even when a recording is already running. His panel starts from a default and never asks what is happening now.

The example `RecordingControls` React component in the Zoom plugin (anthropics/knowledge-work-plugins), written for the Zoom Video SDK for Web, reads the current values at the start. It keeps three pieces of state: `status`, initially `RecordingStatus.Stopped`, and `canRecord` and `showConsent`, both initially `false`. It obtains the recording client from `client.getRecordingClient()`, then sets real values inside `useEffect`:

```typescript
const [status, setStatus] = useState<RecordingStatus>(RecordingStatus.Stopped);
const [canRecord, setCanRecord] = useState(false);
const [showConsent, setShowConsent] = useState(false);

const recordingClient = client.getRecordingClient();

useEffect(() => {
  setStatus(recordingClient.getCloudRecordingStatus());
  setCanRecord(recordingClient.canStartRecording());
}, [client, recordingClient]);
```

The snippet shows only the initial-state lines; the full effect also registers event listeners.